**Q: A turn in claude.ai/code failed with `This model needs a newer version of Claude Code`. I'm in a browser, so what is there for me to update?**

Nothing in the browser. When your session runs in a self-hosted environment (public beta on Team and Enterprise plans), it uses the Claude Code version that your organization's runners start sessions with. That version is older than the session's model requires, so the API rejects the request.

Whoever operates the runners needs to upgrade them to the version that the message asks for, or a later one. Until that happens, you can pick a different model in the session.